Weeks after a database restore, a video captioning company is ready to return its temporary zero for workspace retention to the normal value. The engineer has edited the file and considers applying it while captioning jobs are in progress.

On self-hosted Claude Managed Agents with Docker Compose, applying the value stops the sandboxes that are running, so timing matters. He works in the running release's Compose directory, in a terminal where `ANTHROPIC_API_KEY`, `ANTHROPIC_AUTH_TOKEN`, `ANTHROPIC_BASE_URL`, and `CMA_SANDBOX_WORKSPACE_KEEP` aren't set. If he exported `COMPOSE_FILE` for the stack, he exports it there too. Then he runs:

```
docker compose up --build -d
```

On Kubernetes, where the setting is `dispatcher.retentionDays`, he goes to the top directory of that release's archive and runs `helm upgrade` for the sandbox chart with that release's values files.